Customers of Hana's live chat window occasionally see an answer begin, then begin again with the same sentences. Her app uses the Anthropic Ruby SDK with `BetaAutoResumeMiddleware`, the beta middleware that finishes turns that stop early, along with the `fallbacks` request param for refusals, and it prints the reply from `stream.text`.

With auto-resume on, a fallback model starts the text again instead of continuing it. Text before a `fallback` block can therefore be repeated after that block.

The remedy is in the display. When the `fallback` block arrives, Hana clears the reply's displayed text since the last tool result. The history itself is sent back unchanged. Because `stream.text` yields just the text deltas and does not include the `fallback` block, she has to read the stream's events, iterating with `stream.each do |event|`, to notice it.